Before letting Claude run simulations for a solar-panel sizing tool, an engineer needs to know what machine the code will run on. Her scripts were written on a workstation with many cores and plenty of memory, and she wonders whether they will fit.

The code execution tool on the Claude API runs in a secure, containerized environment built for running code, with a higher focus on Python. The container is Linux-based, uses the x86_64 (AMD64) architecture, and runs Python 3.11. It has 5 GiB of RAM, 5 GiB of workspace storage and 1 CPU.

Those figures give her a checklist. Scripts must work on Python 3.11, data held in memory must fit within 5 GiB of RAM, and inputs plus outputs must fit within 5 GiB of storage. A job designed to spread across many cores has one CPU available.